Customers write to support for many reasons. They hit a technical issue, need account management, ask for product information or want user guidance. They send feedback, raise something order-related or file a service request. Others bring security concerns, compliance and legal questions or a need for emergency support, and some ask about training and education or about integration and API matters. Those twelve purposes are Anthropic's example top-level user intent categories for routing tickets with Claude.